A `compact_20260112` edit, the opt-in for threshold compaction (beta) in the Claude Messages API, carries a trigger measured in input tokens. Once a request's input tokens reach it, the API starts summarizing older context. The trigger is 150,000 by default, and 50,000 is the lowest value allowed. This Python fragment sets it to 100,000 and is sent with the `compact-2026-01-12` beta header:

```python
context_management={
    "edits": [
        {
            "type": "compact_20260112",
            "trigger": {"type": "input_tokens", "value": 100000},
        }
    ]
}
```